**Q: Can't I just paste a sample input and answer at the bottom of my prompt and let Claude figure out what it's for?**

A bare paste skips three best practices for presenting examples to Claude. Use XML tags to structure the example clearly, for instance `<sample_input>` around the input and `<ideal_output>` around the desired response. Be explicit about what you're showing, with a lead-in line such as "Here is a example input with an ideal response". And when it isn't obvious why the example is good, explain it.

That last practice is conditional, so judge each example. For something like a meal plan, a sentence after the output noting that it is well-structured and matches the athlete's goals tells Claude which qualities make it ideal.